**I picked `TIMEOUT = 47` by feel for my Agent Skill script. Does it matter?**

*It works, and honestly I couldn't tell you why 47.*

It matters, and not being able to explain the number is the problem. Unexplained values in a script bundled with an Agent Skill are "voodoo constants," a term tied to Ousterhout's law, and they should be avoided:

```python
TIMEOUT = 47  # Why 47?
RETRIES = 5  # Why 5?
```

Configuration parameters should be both justified and documented. The reasoning is simple: if you, the author, don't know the right value, it is unclear how Claude would determine it. Choose a value that you can defend, then write the reason in a comment next to the constant.